**Is Haiku or an older Opus enough for browser use?**

*Full model list for `browser_toolset_20260801`, please. We call Claude directly and via Google Cloud.*

The Claude API and Claude Models on Google Cloud (both Anthropic managed and Google managed) share one list, which also holds for Microsoft Foundry hosted on Anthropic. The browser use tool is available through the Messages API on:

- **Fable:** Claude Fable 5.2, 5.1 and 5
- **Mythos:** Claude Mythos 5.2, 5.1 and 5
- **Opus:** Claude Opus 5.6, 5.5, 5 and 4.8
- **Sonnet:** Claude Sonnet 5.6, 5.5 and 5
- **Haiku:** Claude Haiku 5.5

That makes 14 models, with Haiku 5.5 and Opus 4.8 both included. Other platforms, such as Amazon Bedrock and Microsoft Foundry hosted on Azure, have their own lists.